**Custom tools such as `lookup_order`**

A custom tool in Claude Managed Agents (beta) is declared in `tools` with `"type": "custom"` and is run by your application. The application holds the API key for the order API, so the agent needs neither `bash` nor a credential. Validate each call's input, for example that the order belongs to the ticket's sender, and limit what the tool can touch. This Python tool stays on the default `always_allow` policy because it only reads and the application checks its calls.

```python
{
    "type": "custom",
    "name": "lookup_order",
    "description": "Look up one order by its ID. Returns the status, the items, and the delivery date.",
    "input_schema": {
        "type": "object",
        "properties": {
            "order_id": {
                "type": "string",
                "description": "The order ID from the ticket",
            },
        },
        "required": ["order_id"],
    },
}
```